To change the wording of a text layer in a Claude Design artboard by keyboard, step to it with Tab or Shift+Tab, press Return (Enter on Windows) to begin editing, and press Escape or Tab when you're done. If the text sits inside another layer, Return on that outer layer takes you in, and Shift+Return (Shift+Enter on Windows) brings you up a level. The first layer is reached with Home and the last with End. Screen reader users are told the current selection and where it falls, for example 1 of 5.